The Enterprise AI Transformation Guide for Life Sciences, written by Anthropic, sets a cadence for monitoring a pilot's success metrics. It recommends tracking them weekly to catch issues early and reviewing them monthly to spot trends. Adjustments, it says, should be based on data rather than assumptions. The guide states that this practice builds accountability and confidence in an organization's AI program.